Q: Does Claude's tool search tool in Java take an empty builder, the way `MemoryTool20250818` does?

A: The regex tool search tool is written with its `type` set on the builder. In the Claude API Java SDK the class is `ToolSearchToolRegex20251119`, it lives in `com.anthropic.models.messages`, and the value you pass is the nested constant `Type.TOOL_SEARCH_TOOL_REGEX_20251119`. Tool search is a non-beta feature, which means the request is sent with `client.messages()` and needs no beta classes. Add it to the request like this:

```java
.addTool(ToolSearchToolRegex20251119.builder()
    .type(ToolSearchToolRegex20251119.Type.TOOL_SEARCH_TOOL_REGEX_20251119)
    .build())
```